**Q: Updating a Claude Tag Slack workspace: do I resend every setting? How do I unset one? What if one value is bad?**

The Claude API's beta Update Slack Workspace endpoint changes the settings that a Slack workspace stores:

```
POST /v1/organizations/claude_tag/slack_workspaces/{id}
```

It is a partial update, so send only what you want to change. A setting left out of the request stays as it is. To unset one, send it as null, which clears it so that the workspace inherits it. Omitting a setting and sending null therefore have different effects. If any value in the request is refused, none of the settings in that request are stored, including the acceptable ones.